Where the advice shows up tells a developer which Claude Platform advisor surface is in use. Guidance from a consulted model that arrives as thread events in a session comes from Claude Managed Agents (beta), configured through the `advisor` member of the agent's `multiagent` block. Guidance returned in `advisor_tool_result` blocks comes from the Messages API, where the advisor is a server tool. Setup differs between the two as well, and on the Messages API the tool is identified as `advisor_20260301`.